**What a Claude prompt for a nonprofit AI policy contains**

A prompt asking Claude for a nonprofit AI policy works well when it has two parts. The first is organizational context: size, population served, sensitive data handled, donor expectations, staff skill levels with AI and concerns about bias. The second is a list of wanted sections: governance structure, data privacy and protection, appropriate use cases, staff guidelines and ethical considerations. Use cases are divided into approved applications, prohibited uses and gray areas requiring case-by-case review.